**Briefing for Practice Managers: Overseeing Clients and Work with the Dext Connector**

**Subject.** The Dext connector, available through the Claude marketplace, gives Claude access to a firm's data in Dext. The listing describes Dext as a bookkeeping automation platform and puts its user base at 12,000+ accounting and bookkeeping firms.

**Seeing the client base.** The portfolio features list clients and narrow that list using any of five filters: accounting integration, product, managed status, health score or next deadline. They also show who manages what and who has access.

**Seeing the work.** The workflow features track what the listing calls flows. These can be followed by status, by due date or by assignee, which shows what is in progress, what is in review and what is at risk across the practice.

**Using the two together.** A manager could ask Claude to list clients by next deadline, then ask who manages those clients, and then ask which flows are at risk. The first two requests fall under the portfolio features and the third under workflow.

**Who sees what.** The connector does not widen anyone's view of the practice. It follows each user's existing Dext permissions, so the practices and clients that a person reaches through Claude are only those already visible to that person in the Dext app. A colleague whose permissions cover part of the client base is limited to that part when asking a portfolio-wide question.